Some LLM-based applications benefit from context augmentation, and there is a data framework meant for that kind of application: LlamaIndex. A developer who wants to read its code goes to the GitHub repository `run-llama/llama_index`, at https://github.com/run-llama/llama_index. The Claude Cookbooks, Anthropic's collection of code and guides for building with Claude, link to that address and pair the framework with Anthropic in a set of example notebooks.